When an agent in Claude Managed Agents runs on any model outside the Claude 4.5 generation, the model judges for itself whether thinking is needed and how much of it to do. Managed Agents applies this behavior on its own, with nothing for the developer to switch on. Its name is adaptive thinking, and it is what Managed Agents uses everywhere except on Claude 4.5 models.